**Meaning of `repository_read_only` in a Claude Tag Bundle update**

`repository_read_only` appears in `error.details.error_code`, with HTTP `400`, when a Bundle update to the Claude Tag API (beta, Claude Enterprise organizations only) carries just the write access list, `repositories`. The trigger is an added entry, meaning one missing from that list in a current read, that covers a repository the Bundle holds as read-only. Two fixes exist. Include `read_only_repositories` alongside `repositories` if write access is intended. If it isn't, remove whatever `error.details.repositories` names, and the access stays read-only.